**Q: We have provisioned throughput on Amazon Bedrock and want the Claude apps gateway to use it up before touching on-demand. How?**

Upstreams in `gateway.yaml` are tried in order, so list the provisioned one first. In `models:`, map the model to the provisioned-throughput ARN under that upstream's name and leave the others on the on-demand ID. Provisioned capacity is then exhausted before failover.

```yaml
models:
  - id: claude-opus-4-8
    label: Claude Opus 4.8
    upstream_model:
      bedrock-pt: arn:aws:bedrock:us-east-1:111111111111:provisioned-model/abcdef
      bedrock-od: us.anthropic.claude-opus-4-8
      bedrock-acct2: us.anthropic.claude-opus-4-8
      anthropic-fallback: claude-opus-4-8
```

This matches a typical chain: provisioned Bedrock, on-demand Bedrock in another region, a second Bedrock account, and the direct Anthropic API last. Falling back to the Anthropic API changes which agreement, geography, and other terms govern the request.